"But that one died ages ago," says a developer at a language-learning app, staring at "Limit of 2 certificates reached" in claude.ai. He counts only one valid signing certificate on the connection to the lesson-authoring tools.

On a Claude Enterprise MCP tunnel, expiry doesn't free a slot; revocation does. A tunnel holds at most 2 certificate authorities (CAs), and every CA certificate that isn't revoked counts, expired ones included. At that maximum, claude.ai shows the message above, or setup fails. His expired CA still occupies the second slot, so revoking it makes room.

Tokens follow the same rule. A tunnel allows 20 connect tokens and 20 setup tokens, and each counts until it's revoked, even after it expires. Revoking dead tokens as part of each rotation keeps those maximums from filling up.